# How to ask Anthropic for zero data retention and check that it was applied

Zero data retention (ZDR) is an arrangement in which Anthropic does not store a customer's inputs or outputs, apart from stated exceptions such as complying with law or combating misuse or harm. It is separate from Anthropic's default approach to data retention, and it goes through a request that Anthropic reviews. These steps are for customers of Claude Platform and of Claude Code on Enterprise plans.

**Step 1: List your organizations.** Anthropic reviews and applies ZDR requests one organization at a time. Before making contact, write down every organization that your company has, so that none is left out of the conversation.

**Step 2: Contact Anthropic's Sales Team.** Questions about ZDR go to the Sales Team. You do not need to be a customer yet, since both current and prospective customers of Claude Platform or Claude Code on an Enterprise plan can ask.

**Step 3: Say that you have more than one organization.** If your list from step 1 has several entries, make sure the Sales Team knows about them. Because handling is per organization, a request applied to one organization should not be assumed to extend to the others.

**Step 4: Confirm the result.** Claude Platform users can check their account by opening Settings > Privacy Controls > Data retention period, which is where they can confirm that ZDR is applied.

Until ZDR has been applied to an organization, do not describe that organization as having it.